**When a business team asks legal for an NDA**

Mutual or unilateral is one of five questions to settle before a templated reply to a non-disclosure agreement (NDA) request can be customized. The other four are which business team is asking and who its contact is, the name of the counterparty, what the NDA is for, and whether there are special requirements. This checklist is what Claude is instructed to put to the user in Step 4 of the `/legal-response` skill, part of Anthropic's Legal Productivity Plugin for in-house legal teams.